**Apify Actor output schemas: does the Claude plugin generate them, and which files?**

It does, through the `apify-generate-output-schema` skill. The skill analyzes the source code of an Apify Actor (a serverless cloud program for scraping, automation or data processing) and generates output schemas from it. The Apify plugin listing names three files: `dataset_schema.json`, `output_schema.json` and `key_value_store_schema.json`. The skill is intended for use when you are creating an Actor's output schemas and also when you are updating them, so it applies to an Actor that already has schemas as well as to one that has none yet.